Cache diagnostics needs no beta header. On the first-party Claude API the feature is generally available, and it is opt-in: a request enables it by including the `diagnostics` object. Its reach beyond the Claude API is limited. Amazon Bedrock and Vertex AI do not support it, while Claude Platform on AWS and Microsoft Foundry are unconfirmed and should be tested before an application relies on the feature there.